**Longtime vim user here. Last I tried, `%` did nothing in Claude Code's vim mode. Still unsupported?**

It's supported now. Claude Code 2.1.301 (October 15, 2026) added the `%` motion to vim mode, where it jumps to the matching bracket.

You can press `%` alone to move the cursor, or combine it with the d, c and y operators. That gives you `d%`, `c%` and `y%` to delete, change or yank with the matching bracket as the motion's target. If `%` still has no effect in vim mode, run `claude --version` and confirm that you have 2.1.301 or newer.